**Q: One of our agent's tools runs a long build, and users sometimes wander off mid-chat. Does idle time matter for message threads on the Claude API?**

It does. A message thread, which lets each call after a conversation's first send only its new messages, lasts for a limited time. It helps only when the gaps between calls are shorter than that lifetime.

Count the whole gap from one call to the next. Tool execution belongs to it, so your long build counts, and so do the user's pauses. Measure those gaps in your real conversations and compare them with the current thread lifetime before adopting threads. When a thread can't be continued, the whole conversation is sent again, which is slower than having used no thread.